**Q: We're brainstorming prompts for our MCP server and the list is getting long. More prompts means a more useful server, right? How do we decide what belongs?**

Relevance and expertise are the better guides. Prompts in an MCP server, meaning the pre-built instructions that clients can request and send to Claude, should focus on tasks that are central to the server's purpose. A server for working with documents is a natural home for a prompt that reformats a document into Markdown. Each prompt is also meant to provide value that users couldn't easily get on their own, so it should represent the author's expertise in the domain that the server covers.